Out on a trail with weak signal, a birdwatching app's client gave up waiting and sent its last request a second time. The request was a retry after a refusal in a Claude message thread, and the first copy had already gone through.

Both copies carried the same token from fallback credit, a beta feature (header `fallback-credit-2026-07-01`, supported on models such as `claude-mythos-5-1`) that lets a refused request continue on another model without paying to cache the conversation twice. The duplicate received a 400 `invalid_request_error`:

```text
fallback_credit_token: has already been redeemed; retry without it
```

A token that comes from a message thread works once, and the first copy used it. Resending it again will meet the same rejection. When the app sees this message and still needs a response, it removes the token and sends the request without it.